# The marketplace allowlist and blocklist in Claude Code

A Claude Code plugin marketplace is a catalog of plugins, and its *source* is the git repository, URL, or local path that Claude Code fetches the catalog from. Two managed settings, the policy administrators deliver to every machine in an organization, decide which sources plugins may come from. Both compare against the source of the marketplace that offers a plugin. The plugin's own entry inside that marketplace plays no part in the match.

**`strictKnownMarketplaces`** is the allowlist. It can also be spelled `allowedMarketplaces` on Claude Code v2.1.232 or later. An empty list is the strictest value, because it shuts out every source, the official marketplace included:

```json
{
  "strictKnownMarketplaces": []
}
```

The allowlist has three limits. Listing a source doesn't register that marketplace on any machine, the list can't narrow the entries inside a marketplace it allows, and it doesn't block the `--plugin-dir` flag.

**`blockedMarketplaces`** is the blocklist, and Claude Code consults it ahead of the allowlist. A marketplace that is already registered from a source the blocklist doesn't match isn't blocked by it.

Enforcement happens at two moments. The first comes before any download: when a user adds a marketplace, and on each install, update, refresh, and auto-update. The second comes at session start, when Claude Code re-examines marketplace plugins that are already installed. If a list keeps one from loading, `/plugin` reports an error such as `Marketplace "<name>" is not in the allowed marketplace list` or `Marketplace "<name>" is blocked by enterprise policy`.